Two hundred questions about one long manual mean two hundred batch requests carrying the same text. The Claude Message Batches API supports caching for this case. A Python program defines the manual once as a text block, passes that unchanged value as `system` to every request, and puts each question in the user message. The marker on the manual's block that applies prompt caching is `"cache_control": {"type": "ephemeral"}`.

```python
shared_system = [
    {"type": "text", "text": manual_text, "cache_control": {"type": "ephemeral"}}
]

requests = [
    Request(
        custom_id=f"manual-{i}",
        params=MessageCreateParamsNonStreaming(
            model="claude-opus-5-6",
            max_tokens=16000,
            system=shared_system,
            messages=[{"role": "user", "content": question}]
        )
    )
    for i, question in enumerate(questions)
]
```